A company that runs a campsite-reservation assistant on Claude keeps all of its encryption keys in one central AWS account, and its engineer assumes the key for a new safety-data bucket will live there too. That isn't how the setup file is built. For customer-owned storage on Amazon S3, the part of Enterprise Frontier Safeguards (EFS, in beta) that holds a workspace's Sealed Safety Data in your own bucket, the file creates the KMS key in the same AWS account and region as the bucket.

Seven regions are supported: `us-east-1`, which is the recommended one, `us-east-2`, `us-west-2`, `eu-central-1`, `eu-west-1`, `ap-northeast-1`, and `ap-southeast-2`. The engineer should settle on one before creating anything, since a bucket's region can't be changed afterward.